**What exactly appears on the stream when a Claude Managed Agents tool call needs approval, and does the whole session pause?**

The signal is on the tool-use event itself. Whether it's an `agent.tool_use`, `agent.mcp_tool_use` or `agent.custom_tool_use` event, it carries `evaluated_permission === 'ask'`. Ordinarily the session then goes idle and stays there until your client sends a `user.tool_confirmation` event with the decision.

Async tools change the picture. With them, only the call in question waits, and the idle event might not come at all. Detect pending approvals from the `evaluated_permission` field on the tool-use event, since an idle event isn't guaranteed to follow.